**Which version header does the Spend Limits API need, and what do I send support when a call fails?**

Every request to the Claude Enterprise Spend Limits API must include the `anthropic-version` header. With cURL you add it yourself, alongside your Enterprise Admin API key in `x-api-key`. The Anthropic SDKs and the `ant` CLI send `anthropic-version` for you.

When a call fails, the error response follows the standard Claude API error shape, so there is no separate format to learn for spend limits. The response body contains a `request_id`. Quote that value when you contact support; logging it on failed calls keeps it at hand.